Section 10.9 of the clinical-trial-protocol skill, from Anthropic's anthropics/healthcare repository, describes query resolution and database management for a trial. The system generates automated queries for missing or inconsistent data, and the monitor generates manual queries during monitoring visits. The site responds by correcting the data or providing an explanation, and the monitor or data manager closes the query after review. User acceptance testing of the database takes place before go-live. Database lock for analysis comes after all queries are resolved and monitoring is complete.